While debugging a coding assistant, an engineer filters the session history for tool calls and suspects some are missing. He asked only for `agent.tool_use`.

Managed Agents sessions in the Claude API (beta) have ten event types with the `agent.` prefix, and tool use is spread across several of them:

- `agent.message`, `agent.thinking`
- `agent.tool_use`, `agent.tool_result`
- `agent.mcp_tool_use`, `agent.mcp_tool_result`
- `agent.custom_tool_use`
- `agent.thread_message_received`, `agent.thread_message_sent`, `agent.thread_context_compacted`

The `types[]` query parameter of the List Events endpoint matches these values against each event's `type` field, so he names all three tool-use types:

```
GET /v1/sessions/{session_id}/events?types[]=agent.tool_use&types[]=agent.mcp_tool_use&types[]=agent.custom_tool_use
```

The result of a custom tool has no `agent.` type. The client sends it, and it appears as `user.custom_tool_result`.